**I assumed tmux behaves identically on every operating system. Anything to know before I use it for Claude Code agent team panes?**

That assumption doesn't hold. `tmux` has known limitations on certain operating systems, and it traditionally works best on macOS. This matters for split-pane mode in Claude Code agent teams (an experimental feature), the display mode that gives every teammate its own pane and requires tmux or iTerm2.

The suggested entrypoint into `tmux` is to run it from iTerm2 like this:

```bash
tmux -CC
```

Windows users who want split panes run Claude Code and tmux inside WSL. If `tmux` gives you trouble on your system, in-process mode keeps all teammates in your main terminal and works in any terminal.